A hobbyist writes a script that summarizes his podcast transcripts with the Claude API. To get going quickly, he pastes his secret credential straight into the file and pushes it to a public repository. Later the script starts failing with a 401, an `authentication_error`.

Putting an API key in code is a common mistake, and the error it leads to is a 401 from a leaked key. A revoked or deleted key is one cause of that status, and a 401 is not retryable.

The key belongs in an environment variable. He deletes it from the script and sets `ANTHROPIC_API_KEY` to a valid key in the environment where the script runs:

```bash
export ANTHROPIC_API_KEY="your-key-here"
```

The repository then holds only code.